Switching a tax-season bookkeeping chat over to Claude Opus 5.6, a developer changed the model string and left the output cap at 4,000 tokens. The chat relies on automatic summaries of older turns, so that number deserves a second look.

The app uses threshold compaction, a beta Messages API feature that condenses older context once input tokens reach a threshold. The request's `max_tokens` also caps that summary, and Claude Opus 5.6 writes long summaries, so the limit should be 16,000 or more on this model. A lower value can leave the summary cut off or missing, with no error returned. In Python:

```python
response = client.beta.messages.create(
    betas=["compact-2026-01-12"],
    model="claude-opus-5-6",
    max_tokens=16000,
    messages=messages,
    context_management={"edits": [{"type": "compact_20260112"}]},
)
```

At the `xhigh` or `max` effort level, the minimum becomes 64,000, with streaming.